Getting a fresh Zoom access token without sending the user back through authorization requires a second, longer-lived credential. Roughly 90 days is a common lifetime for it in some user-based flows, though the oauth skill of the partner-built Zoom plugin cautions that this is changeable behavior that depends on the flow, the account and the app configuration. The credential is the refresh token, documented in that plugin within Anthropic's knowledge-work-plugins repository.